One request to review hundreds of documents can put many agents to work when a Claude Managed Agents (beta) agent has dynamic workflows enabled, and all of them consume tokens during the workflow run, the background execution of the program the agent wrote. The control to set for this is the session budget. Its amount is counted in cents rather than dollars, so a developer who intends $5 enters "500". Sessions whose agent has `"workflows": {"type": "enabled"}` should carry one.